**`ANTHROPIC_DEFAULT_FABLE_MODEL`, `ANTHROPIC_DEFAULT_SONNET_MODEL`, and per-model fallback setup**

These environment variables finish Claude Code's automatic fallback setup for safety-flagged requests on Amazon Bedrock, Google Cloud's Agent Platform, and Microsoft Foundry. Every session first sets `ANTHROPIC_DEFAULT_OPUS_MODEL` to an Opus model ID. Then:

* **Fable models**: set `ANTHROPIC_DEFAULT_FABLE_MODEL` to your Fable model ID.
* **Opus 5 or later**: start the session with the full model ID, and use another Opus model's ID in `ANTHROPIC_DEFAULT_OPUS_MODEL`.
* **Sonnet 5.5 or later**: start the session with the full model ID, and set `ANTHROPIC_DEFAULT_SONNET_MODEL` to another Sonnet model's ID for flagged requests to re-run on.